The "not a valid version" error of the Claude Platform Compliance API is a 400 `invalid_request_error` about the value of the `anthropic-version` header. It has two triggers: the value is empty, or it is not an available API version. The message quotes whatever was sent:

```text
anthropic-version: "2026-10" is not a valid version
```

Every Compliance API endpoint returns it, unlike the missing-header message, which comes from only some endpoints. Setting the header to an available version resolves it.